**Decision guide: choosing a Zoom Rooms API call for check-ins, bookings and settings**

Several Zoom Rooms API operations sound alike. The questions below separate them, using the inventory in the partner-built Zoom plugin's `rooms.md` reference.

**Who is checking in?** A visitor with an invitation is checked in through `POST /visitor/invitation/{invitationId}/checkin` (`checkinVisitor`). Checking in to a workspace reservation goes through `POST /workspaces/events` (`reservationEvent`), which also covers checking out.

**Whose reservations are needed?** For one workspace, use `GET /workspaces/{workspaceId}/reservations` (`listReservations`). For one person, use `GET /workspaces/users/{userId}/reservations` (`userListReservations`). For workspaces that were released by timeout, use `GET /workspaces/released_workspaces_by_timeout`.

**Is the booking new or existing?** A new one is made with POST on `/workspaces/{workspaceId}/reservations` (`createReservation`). An existing one is addressed at `/workspaces/{workspaceId}/reservations/{reservationId}`, with GET to read, PATCH to update and DELETE to delete. Its questionnaires are listed by:

```
GET /workspaces/{workspaceId}/reservations/{reservationId}/questionnaires
```

**Which setting is changing?** Workspace settings are updated with `PATCH /workspaces/settings` (`updateWorkspaceSettings`). Workspace photos have their own path, `/workspaces/settings/photos`, where POST adds a photo and DELETE removes photos. The workspace calendar free/busy event sits under a user's path, `/workspaces/users/{userId}/calendar/settings`: GET retrieves it and POST sets it.